**Last I heard, Claude Fable 5 and Claude Mythos 5 were unavailable. Did access ever come back?**

Yes. Anthropic restored access to both Claude Fable 5 (`claude-fable-5`) and Claude Mythos 5 (`claude-mythos-5`) on July 1, 2026, so what you heard is out of date. The two models launched on June 9, 2026 with different audiences: Claude Fable 5 was open to all customers, while Claude Mythos 5 was for Project Glasswing participants. Anthropic published a statement with more information about the restoration at anthropic.com/news/redeploying-fable-5.